**Where Claude ends up on or off: a lookup table for Claude Tag**

An organization that restricts Claude Tag to approved Slack channels enables those channels first and then follows the steps that turn Claude off by default. The table gives the result for each kind of Slack conversation. API actions use the Claude Tag API, a beta for Claude Enterprise organizations only.

| Conversation | Result |
|---|---|
| Approved channel, set up with `enabled` as `true` | On |
| Approved channel shared across an Enterprise Grid | Might be turned off |
| Channel that Claude is invited to afterward | Off, inherited from the default |
| Group direct message | Off |
| One-to-one direct message | Not covered by the steps |
| Unapproved channel or workspace storing `enabled: true` | Needs the stored value cleared |

The first row comes from setting up the channel with `enabled` (`Enabled` for C# and Go) equal to `true`. A channel that was already set up accepts the same request and keeps its other settings.

Two rows point elsewhere. Both one-to-one direct messages and a Grid's shared channels are handled in "Limit Claude Tag to specific channels" in the Claude Tag documentation: https://claude.com/docs/claude-tag/admins/restrict-access#limit-claude-tag-to-specific-channels.

The last row explains why switching off **Enable Claude Tag in Slack** leaves work to do. Workspaces and channels can hold their own `true`, so all of them are audited. This Python request clears a workspace's stored value by sending `None` (`null`), which makes the workspace inherit again:

```python
client = anthropic.Anthropic()

client.beta.organization.claude_tag.slack_workspaces.update(
    "slws_011CZkZnWa7xPc3uJfZe5LgT",
    settings={"enabled": None},
)
```

Approved channels keep their stored `true`.